# Fitting 200k tokens of English under a 1 MB ceiling

Two sizes frame how much text a Full content span carries in Claude API OpenTelemetry tracing. A span should have room for a 200k-token context window of English text, and it should pass through the many proxies and observability platforms that cap requests at 1 MB. If the **Provider** selected in the Console is a partner platform, the Console applies a limit suited to that platform. The default that satisfies both sizes is a content limit of up to 0.75 MB for each span.